An insights director is about to forward a market-size figure to the board. It came out of a chat with Claude, and if a board member asks where the number originated, she needs a precise answer.

If the figure came through the Euromonitor Passport connector, she has a way to check. According to the connector's marketplace listing, "every response includes traceable citations to Passport sources." A citation here is a reference leading back to the underlying Passport source, and users can follow it to validate every figure before using it. So her routine is to find the citation attached to the response, follow it into Passport, confirm the number matches, and only then send it on. The listing presents this under the benefit "Share with confidence."